**Update Bundle Repositories treats a sent list as complete**

The Update Bundle Repositories request accepts a Claude Tag Bundle's write access list (`repositories`), its read-only list (`read_only_repositories`), or the pair. Whichever list you include becomes the whole list: an entry missing from it is removed, even one that a person added in claude.ai. If your code maintains its own copy, fetch the current list first, merge in the entries that should stay, and send the result. The request is in the Claude Tag API, which is in beta and open to Claude Enterprise organizations only.